# Support thread: "My search batch ran long and some answers stop halfway"

**Customer:** We sent a very large job to the Message Batches API, and every Claude request in it uses web search. It took longer than we planned, and several results show `stop_reason: "pause_turn"`. Is the batch version of web search weaker than the normal one?

**Support:** The batch worker runs the very server-side agentic loop that the synchronous Messages API uses to execute server tools, so the mechanism is the same. Your two symptoms have separate explanations.

The long run is consistent with throttling. To keep highly concurrent batch processing from exhausting your web-search rate limit, the worker throttles `web_search` per organization. Throttled requests are retried by the batch itself, which leaves nothing for your code to handle, but very large web-search batches might need more time.

As for `pause_turn`, it means that the turn did not complete. A batch holds no open connection, so its loop can run more iterations in a turn than a synchronous request before it pauses. It can still pause.

**Customer:** How do we get the rest of those answers?

**Support:** Follow the `pause_turn` continuation pattern: submit the paused assistant content in a follow-up request. A new batch works, and so does a synchronous request.

**Customer:** Half of the job had Resumable Messages enabled.

**Support:** That feature is in beta, and it has its own route. Continue those results in a later batch, and include each one's resumption token along with the paused content. Resume them soon, since a resumption token can expire shortly after the batch ends.